**I want to break down Claude Code requests by fast mode, effort level and whether a subagent sent them. Which fields do I group by?**

All three are on the `claude_code.api_request` OpenTelemetry event. `speed` is `"fast"` or `"normal"` and shows whether fast mode was active. `query_source` names the subsystem that issued the request, with values such as `"repl_main_thread"`, `"compact"`, or `"agent:custom"` for a user-defined subagent. `effort` is the effort level applied to the request: `"low"`, `"medium"`, `"high"`, `"xhigh"` or `"max"`.

Plan for an empty group on `effort`. The attribute is absent whenever Claude Code sends no effort level, for example on a model that doesn't support effort.